**Q: A teammate's tool-using agent on Claude Opus 4.5 sets `budget_tokens` higher than `max_tokens`. I was sure that's always rejected. Why does it work?**

Your rule holds only without interleaving. Interleaving means that Claude thinks between tool calls, which extended thinking (thinking type `"enabled"` on the Claude API) does on Claude Opus 4.5 with the `interleaved-thinking-2025-05-14` beta. In that mode, `budget_tokens` covers all the thinking blocks of one assistant turn taken together, so it can be larger than `max_tokens`. An upper bound still exists: the model's context window. A budget larger than the context window returns a 400 error. Without interleaving, the budget has to be less than `max_tokens`, and an equal or larger value gets the 400 error you expected.